In a gym's membership chat, calls to Claude are scattered through the screen-drawing code, and each one assembles the conversation history differently.

Anthropic's Python customer support example shows a tidier arrangement. One `ChatBot` class, kept in `chatbot.py`, encapsulates the interactions with the Anthropic SDK. It has two main methods: `generate_message` calls the Claude API, and `process_user_input` deals with each message a user sends. The module runs `load_dotenv()` first, and the constructor then creates the client:

```python
from anthropic import Anthropic
from dotenv import load_dotenv

load_dotenv()


class ChatBot:
    def __init__(self, session_state):
        self.anthropic = Anthropic()
        self.session_state = session_state
```

History lives in `session_state.messages`, where `process_user_input` appends user and assistant turns. The gym's interface code creates the bot and calls `process_user_input` with the member's text. The class is also the piece that can be ported to any language, whereas the example's Streamlit interface is Python only.